A shape colored `#D97757`, drawn in a `0 0 24 24` view box, sized 20 by 20 and marked `aria-hidden="true"`, precedes the label in Anthropic's sign-in and Linked billing button samples. That shape is the Claude logo, embedded as SVG within the anchor. This Linked billing example from the Claude Platform OAuth beta leaves out the path data:

```html
<a class="claude-button" href="/claude/billing/link">
  <svg xmlns="http://www.w3.org/2000/svg" viewBox="0 0 24 24" width="20" height="20" aria-hidden="true">
    <path fill="#D97757" d="..."/>
  </svg>
  Link your Claude organization
</a>
```